Under Section 9.4.6 (Planned Interim Analyses) of the FDA clinical protocol template in Anthropic's anthropics/healthcare clinical-trial-protocol skill, a protocol should pre-specify, to the extent possible, the criteria that would prompt an interim review of safety and efficacy data and trial futility. If the interim analyses could result in an adjusted sample size, the protocol should discuss the statistical algorithm to be used when evaluating results.